**Marketing Writes and Search Writes in Loomi Connect Compared**

Loomi Connect, the Claude marketplace plugin for Bloomreach Marketing and Bloomreach Search, includes write tools for both products. The two kinds of write differ in when the change takes effect.

| | Bloomreach Marketing | Bloomreach Search |
|---|---|---|
| What Claude can create or update | Campaigns and scenarios | Ranking rules and A/B experiments |
| State after the write | Saved as a draft | Merchandising writes alter the live search configuration |
| When it takes effect | Only after activation in the Bloomreach UI | Immediately, for site visitors, in the case of merchandising writes |

On the Marketing side, a campaign or scenario that Claude builds or edits remains a draft, and nothing goes live until it is activated in the Bloomreach UI. The write tools can also manage related Marketing objects, such as filters and catalog items, where permitted.

Search merchandising writes have no such waiting stage. They change the live search configuration for people visiting the site as soon as they are made.

Four creation tools appear in the plugin's tool list: `create_email_campaign`, `create_sms_campaign`, `create_scenario` and `create_discovery_experiment`. The first three name campaigns and scenarios, the Marketing objects that Loomi Connect saves as drafts. The fourth names an experiment, and A/B experiments are among the things Loomi Connect can create or update in Search.